A 1366x768 display needs no shrinking for Claude models earlier than Claude Opus 4.7. Its longer side is under 1,568 pixels and its 1,049,088 pixels are under roughly 1.15 megapixels, the two limits those models set for a computer use screenshot on the Claude API. Both ratios in the Python code below exceed 1 for this display, so the `1.0` entry wins and the image is not enlarged.

```python
import math

long_edge = max(1366, 768)
total_pixels = 1366 * 768
scale = min(1.0, 1568 / long_edge, math.sqrt(1_150_000 / total_pixels))
```

The smallest of the three values is the scale factor.